**Worked Example: Two Trips Planned with the Wyndham Plugin**

Suppose a traveler has added the Wyndham Hotels and Resorts plugin from the Claude marketplace. She holds a balance of Wyndham Rewards points and wants to plan a European beach stay and a drive through New England. Both requests below come word for word from the prompts that the plugin's listing suggests.

For the first trip she types: "Which Wyndham hotel near a beach in Europe gives me the best value for 100,000 Wyndham Rewards points?" The question draws on the plugin's rewards feature, which lets users look into how to spend their Wyndham Rewards points, and how to get the most from them, on free and discounted nights around the world.

Her second request is "Plan a New England road trip with Wyndham hotels along the route." It names a region and a type of trip. She could add her travel dates, a nightly budget or an attraction she wants to stay near, since the plugin supports searching by destination, budget, travel dates, local attractions and more. The listing says the recommendations that users get are personalized and tailored to their needs.

Neither prompt names a tool, because the plugin is designed for finding hotels the way people naturally talk. The listing does identify the four tools that come with it: `price_check`, `read_guide`, `render` and `search`.